# Worked Example: Planning a Notion Data Source Query

Suppose a task tracker in Notion has a `status` property named Stage, a `multi_select` named Tags and a `date` named Due. The aim is to find unfinished tasks that are tagged urgent or due next week. The steps follow the Notion API reference in the notion-api skill of Anthropic's claude-tag-plugins repository.

**Confirm names and types.** Filters are keyed by property name and type, so fetch the schema with `GET /data_sources/{id}`. It maps each name to `{id, type, <type>: {config}}`. The pages returned by a query use `{id, type, <type>: <value>}` instead.

**Pick a condition per property.**

- For c1, Stage uses `does_not_equal`. Like `select`, `status` supports `equals`, `does_not_equal`, `is_empty` and `is_not_empty`.
- For c2, Tags uses `contains`. `multi_select` shares `contains`, `does_not_contain`, `is_empty` and `is_not_empty` with `people`, `relation`, `created_by` and `last_edited_by`. A `checkbox` would allow `equals` and `does_not_equal`, and `files` would allow the two emptiness tests.
- For c3, Due uses `next_week` with the value `{}`. The other relative conditions, `past_week`, `past_month`, `past_year`, `this_week`, `next_month` and `next_year`, also take `{}`. Dates support `equals`, `before`, `after`, `on_or_before`, `on_or_after`, `is_empty` and `is_not_empty` as well.

**Combine them.** Compound filters use `and` and `or` and nest to two levels:

```
{"and": [c1, {"or": [c2, c3]}]}
```

**Sort.** Order by a property or by a timestamp:

```json
[{"property": "Due", "direction": "ascending"}]
[{"timestamp": "last_edited_time", "direction": "descending"}]
```

Send `filter` and `sorts` in the body of `POST /data_sources/{id}/query`.